**"Ran" and "answered" are two separate checks**

A weekly report for a locksmith training app counts how many refused questions were rescued by a second model. The number looks too high, because it includes cases where trainees saw no answer at all.

The app uses server-side fallback, a Claude Messages API beta (`server-side-fallback-2026-07-01`) that retries refused requests on another model. A `fallback_message` entry in `usage.iterations` shows only that a fallback model ran. That model answered when `stop_reason` isn't `refusal`. A rescued request on `claude-opus-5-5` includes fields like these, where `FALLBACK_MODEL_ID` stands for the fallback model's ID:

```json
{
  "stop_reason": "end_turn",
  "usage": {
    "iterations": [
      { "type": "message", "model": "claude-opus-5-5" },
      { "type": "fallback_message", "model": "FALLBACK_MODEL_ID" }
    ]
  }
}
```

The report should count a rescue only when both conditions hold.